Two engineers share a DataHub connector project. Amara is at the start: she needs to understand an unfamiliar system and judge how hard the work will be. Jonas comes in later, with test scripts in hand and output that someone must interpret. They ask which helper suits each of them.

The DataHub Skills plugin in the Claude marketplace has a separate agent for each need. Amara's is `connector-researcher`, which researches source systems, the systems a connector is built for. It gathers documentation, finds similar connectors, identifies entity mappings and assesses implementation complexity. Jonas's is `connector-validator`, which runs provided validation scripts, analyzes their output and reports results for connector verification steps such as extraction verification, capability checks and code quality gates. The validator works from scripts that are provided to it, such as the ones Jonas holds.